Kwame administers the Claude app for a consulting firm. The developers have finished an MCP server for booking meeting rooms, protected with OAuth so that each person signs in with their own account. They sent him a URL, and he needs to get it into staff hands.

Setup has two parts. First, the company enters the MCP server's URL in the Claude app's organization settings, under Connectors. Second, each staff member finds the server in their own list of connectors and clicks Connect. That opens the company's usual sign-in page.

Once a consultant has signed in there, Claude can book rooms in that person's name. Kwame's rollout note should therefore tell everyone to click Connect and sign in themselves, since entering the URL is only the company's half of the setup.